A C or C++ project may hold files ending in `.c`, `.h`, `.cpp`, `.cc`, `.cxx`, `.hpp` or `.hxx`. Each of those seven extensions appears by name in a Claude plugin marketplace listing that claims support for all common C and C++ file extensions. That listing belongs to Clangd LSP, a plugin that adds C and C++ code assistance to Claude Code through clangd, the official LLVM/Clang language server.